**MCP connector model list by family**

The Claude Managed Agents MCP connector (beta), which links agents to Model Context Protocol servers, supports these models:

- **Fable:** claude-fable-5-2, claude-fable-5-1, claude-fable-5
- **Mythos:** claude-mythos-5-2, claude-mythos-5-1, claude-mythos-5, claude-mythos-preview
- **Opus:** claude-opus-5-6, claude-opus-5-5, claude-opus-5, claude-opus-4-8, claude-opus-4-7, claude-opus-4-6, claude-opus-4-5-20251101
- **Sonnet:** claude-sonnet-5-6, claude-sonnet-5-5, claude-sonnet-5, claude-sonnet-4-6
- **Haiku:** claude-haiku-5-5, claude-haiku-4-5-20251001